The Data plugin for Claude Cowork is a bundle of skills for warehouse and BI work, covering SQL generation, table profiling, dashboard specs and metric narratives. Its skills come already structured to read a data model and write queries against it. Installing the plugin is optional for ad-hoc data questions. If an admin manages plugins and the Data plugin isn't available yet, a plain prompt in Cowork still does the job without it.